Before Devraj's banking-app prototype can open any support channel, he has to tell the support toolkit who the user is and where it may store cached files. He isn't sure which object takes those settings.

In the Contact Center iOS patterns of the Zoom plugin (from Anthropic's knowledge-work-plugins repository), that object is a `ZoomCCContext`. Three properties are set on it: `cacheFolder`, pointed at the app's documents directory; `userName`; and `domainType`, which is `.US01` in the example. The finished context is then handed to the shared `ZoomCCInterface` instance of the Zoom Contact Center iOS SDK:

```swift
let context = ZoomCCContext()
context.cacheFolder = NSSearchPathForDirectoriesInDomains(.documentDirectory, .userDomainMask, true).first!
context.userName = userName
context.domainType = .US01
ZoomCCInterface.sharedInstance().context = context
```

Devraj fills `userName` from his own app and keeps the last line, since that assignment is what gives the SDK his settings.